# Four mistaken assumptions about Claude's browser use tool

Developers arriving from other tool integrations sometimes carry expectations that don't fit `browser_toolset_20260801`, the toolset that lets Claude work in a browser through individual member tools such as `navigate` and `left_click`.

**"The API will do the browsing for me."** It won't. Web fetch and web search are server tools that the API runs, but browser use is an agent loop hosted in your application. Claude names member calls, your executor (the code that controls the browser) performs them, and you send back what happened. The exchange repeats until the answer is text.

**"One round of results completes the task."** Sending results leads to one of two outcomes. Claude examines the page text, accessibility trees, screenshots and tab state that it received. It then either writes its response to the user or requests more member calls, which you run and answer exactly as before. Write the application to handle both outcomes after every round.

**"Several calls in one turn can run at the same time."** The response has the same shape as parallel tool use, which makes this an easy slip. Browser calls must be executed one after another, following their position in the response. Consider `left_click`, `type` and `key` in a single turn: a later step usually depends on the one before it, so the sequence has to be preserved.

**"With streaming, I'll assemble each input from fragments and act as soon as it parses."** A streamed response delivers each member's `input` in a single, complete `input_json_delta`, so there are no fragments to stitch together. Hold off on execution until the whole turn has arrived, and then run the calls in order.